**Where in the Anthropic Python client does Claude Tag channel deletion live? I can't find the method.**

It sits under the beta namespace, at `client.beta.organization.claude_tag.slack_channels`. Call `delete` with the channel's `slch_` ID:

```python
client = anthropic.Anthropic()

deleted = client.beta.organization.claude_tag.slack_channels.delete(
    "slch_011CZkZmRt4vNq8sHbYw2KdX"
)

print(deleted.slack_channel_id)
```

This removes the channel from Claude Tag and prints its ID. Two cautions apply. The removal can't be undone. The API also usually refuses the call while Claude is on in the channel, so set the channel's `enabled` setting to `false` beforehand. The Claude Tag API is in beta for Claude Enterprise organizations only, and this code needs the Enterprise Admin API key in `ANTHROPIC_API_KEY`.